**Check old eval runs for thinking-check errors before trusting their score**

Last month's quality number is usable as a "before" value only under one condition: none of the requests that produced it were rejected with a 400 by the Claude API check that matches replayed `thinking` blocks to their conversation. That check runs on models with preserved thinking, Claude Mythos 5.1 and Claude Haiku 5.5 among them. A score free of such errors is a clean preserved-thinking baseline. Any existing score is written down ahead of code changes, along with the break share and each broken conversation's first-break turn.